**How a proxy behind the Claude apps gateway reads who sent a request**

A proxy you operate can identify a developer in two ways. The subject from the identity provider (IdP), taken from the `sub` claim of the token, arrives in `x-claude-gateway-user-id`. The email address, provided the IdP supplied one, arrives twice: in `x-claude-gateway-user-email` and in `x-litellm-end-user-id`. The Claude apps gateway attaches them to each request for that upstream once its `gateway.yaml` entry has `forward_user_identity: true`, an option that requires a gateway on Claude Code v2.1.233 or later.